**Q: There are three of us and we'd like to see what our agent is doing. Will launch-your-agent build us a custom UI as part of the first launch?**

Not in v0, the first version. For a founder with a small team that wants visibility, question 8 of Anthropic's launch-your-agent interview maps the interface to the Console (session list and session viewer) plus the agent-overview page that the skill generates. A generated interface is offered where it suits the need, as v1. Claude Code builds it in a follow-up session, and it could be graphical output, a results viewer over the Files/Sessions API, or a way to interact with the agent. For a solo founder who is fine with a terminal, the launch scripts plus `ant` or curl are the interface, with nothing more to build.